A ticket appeared overnight in the support tracker, and Marcus, an Owner of his company's Claude organization, wants to know who asked for it. It was filed by Claude Tag, which is Claude working in the company's Slack channels. Marcus opens the Activity page under Claude Tag in Organization settings, expecting a list of every task with its requester, and finds none.

The Activity page does not log every task and who asked for it. That record is spread across several places, including the Slack thread where the work was planned and reported, the work itself (posts, commits, pull requests), and each connected system's own audit log. Marcus should read the thread and the tracker's audit log. His Claude organization's audit log won't answer the question either, because it covers admin changes, not tasks.